**Q: Ugh. I typed a long prompt in Claude Code, pasted in a stack trace and a screenshot, then hit Ctrl+C by accident and it all vanished. Is it gone for good?**

Not if you're on Claude Code 2.1.288 or later. Press Up while the prompt is empty and the draft comes back.

Version 2.1.288, released October 2, 2026, added recovery for a prompt cleared with Ctrl+C. Pressing the Up key on the empty prompt restores the draft, including pasted text and images, so your stack trace and screenshot return along with the words you typed. The recovery is tied to pressing Up on the empty prompt, so do it before typing anything new.